The Admin API can manage admins in most Claude Console organizations as of January 7, 2027. Before that release, a request to remove an admin or to change an admin's role failed. Such requests can now succeed. The change matters for any script that syncs an organization's members from another system: check what the script sends for the people who are admins, because those requests may now take effect.